The Squarespace plugin for Claude handles customer contacts with four tools, which its Claude marketplace listing names as follows:

```
squarespace_create_contact
squarespace_get_contact
squarespace_query_contacts
squarespace_update_contact
```

The verbs in the names are create, get, query and update. The listing tells people who already sell on Squarespace that they can keep their customer contacts up to date in a conversation with Claude.